A freelance web analyst has just taken on a client whose sign-up numbers look wrong. He needs to see how many people arrive at the site, how many convert, where they drop out along the way, and whether the measurement itself is broken.

Google Analytics by Markifact, a plugin in the Claude marketplace, addresses each of these questions. It relies on Markifact's Google Analytics MCP, which, according to the marketplace listing, pulls four kinds of reports from Google Analytics 4 (GA4): traffic, conversion, funnel and real-time. The listing also says the MCP audits tracking. So the analyst can use the traffic and conversion reports for the totals, the funnel report for the drop-off, the real-time report for current activity, and the tracking audit to check the measurement.